Fifteen school districts publish lunch menus, and a meal-planning app for parents wants them summarized side by side. Its developer also has six specialist helpers, and she calculated that fifteen readers plus six specialists would pass the cap of 20.

The cap in Claude Managed Agents (beta) counts differently. The limit of 20 on `subagents.predefined_agents`, the coordinator's roster, applies to unique agents and not to running instances. The coordinator may spawn several copies of each listed agent, so one menu reader entry serves all fifteen districts and her roster has seven entries. The reader needs only one line in Python:

```python
"predefined_agents": [menu_reader.id]  # plus the six specialists
```

Every copy works in its own thread, an isolated conversation history. A separate limit does count those: a session holds at most 25 child threads, idle ones included, so a long session should archive finished threads.